Code connectors in Claude Tag cover tools such as GitHub and GitLab, and read and write access is recommended for them. What they add depends on the host. On GitHub, Claude gains branches, pull requests, review, and CI follow-up through the Claude GitHub App. On GitLab, Claude gains issues, merge request comments, and pipeline checks through the GitLab API.